To say when a skill applies, Anthropic's standard Claude Code plugin example writes a description that starts "This skill should be used when reviewing code, enforcing style guidelines, checking naming conventions, or ensuring code quality standards." That text is the `description` field in a three-field YAML frontmatter whose other two fields are `name: Code Standards` and `version: 1.0.0`. The frontmatter belongs to `skills/code-standards/SKILL.md` of the sample `code-quality` plugin, found in the plugin-structure skill of plugin-dev in anthropics/claude-plugins-official.